**Q: What did a Cox Communications field seller's day look like before the AI rebuild?**

It involved a good deal of work by hand. As the June 29, 2026 Claude case study tells it, a seller about to visit a street of small businesses would open Salesforce, research every prospect manually and put together a prep sheet, sometimes printing it to bring to sales meetings. The case study calls the underlying data the real problem. Cox's lead lists, its lists of prospective customers, were only about 13% accurate and were expensive to build. As a result, both sellers and marketers spent effort chasing prospects that went nowhere.